**How to enable the text editor tool with the Python SDK**

The text editor tool lets Claude read and edit text files through commands that your application executes. You turn it on by adding one entry to the `tools` array of a Messages API request.

1. Create a client with `anthropic.Anthropic()`.
2. Add a tool definition whose `name` is `str_replace_based_edit_tool` and whose `type` is a versioned identifier such as `text_editor_20250728`.
3. Optionally set `max_characters`, which controls truncation when large files are viewed. Only `text_editor_20250728` and later versions of the tool accept it.
4. Send a user prompt that may require looking at or changing a file.

```python
client = anthropic.Anthropic()

response = client.messages.create(
    model="claude-opus-5-6",
    max_tokens=1024,
    tools=[
        {
            "type": "text_editor_20250728",
            "name": "str_replace_based_edit_tool",
            "max_characters": 10000,
        }
    ],
    messages=[
        {
            "role": "user",
            "content": "There's a syntax error in my primes.py file. Can you help me fix it?",
        }
    ],
)

print(response)
```

This Python request offers the tool to `claude-opus-5-6` and asks about a syntax error in `primes.py`. When Claude needs to see a file, the response contains a `tool_use` content block carrying the `view` command.

Answering that block is the job of your code. Take the path out of the request, then read the file, or list the entries if the path points to a directory. Continue the conversation by sending a new `user` message that holds a `tool_result` content block with what you read.